Flagging a risk and clearing it are different things for a designed miniprotein binder. Computational descriptors can do the first but not the second for solubility, expression, aggregation, stability and protease resistance, because these are properties that are measured. Claude is given this developability caveat, to use verbatim or close to it in the design dossier, by the honest-limits reference of the binder-gauntlet skill in Anthropic's life-sciences GitHub repository.